A finance manager is wary of handing a cluttered budget sheet to an assistant. Her question is whether edits begin the moment she asks, or whether she gets to see what is planned first.

Under the clean-data-xls skill, part of the financial-analysis plugin in Anthropic's anthropics/financial-services repository, editing comes last. The skill follows a workflow of four steps:

1. **Scope**: settle which cells to work on and profile each column.
2. **Detect issues**: look for problems such as stray whitespace, mixed date formats and duplicates.
3. **Propose fixes**: show a summary table before anything is changed.
4. **Apply**: carry out the fixes.

Because the proposal is the third step and application is the fourth, the manager sees the list of problems and intended fixes while her budget sheet is still untouched.